The Plugins API for Claude Enterprise organizations consists of 18 endpoints, grouped into five resources. The resources are plugins, plugin versions, installation settings, shares, and plugin marketplaces. Installation settings govern who can use an organization-owned plugin, shares show who a member has shared their own plugin with, and plugin versions hold each plugin's version history.